# URL Validation and Signature Verification Compared

The webhook receiver in the Zoom plugin's meeting dashboard example (partner-built/zoom-plugin in anthropics/knowledge-work-plugins) computes an HMAC-SHA256 hex digest with `ZOOM_WEBHOOK_SECRET` for two separate purposes: answering Zoom's URL validation challenge and verifying that an event's signature is valid.

| | URL validation | Signature verification |
|---|---|---|
| Applies to | the `endpoint.url_validation` event | all other events |
| Order | first, before any signature check | second |
| Hashed input | `payload.plainToken` | `v0:{x-zm-request-timestamp}:{JSON.stringify(body)}` |
| Use of the digest | returned as `encryptedToken` | prefixed with `v0=` and compared to `x-zm-signature` |
| Outcome | JSON with `plainToken` and `encryptedToken` | HTTP 401 "Invalid signature" on a mismatch |

The challenge is answered like this:

```javascript
if (req.body.event === 'endpoint.url_validation') {
  const hash = crypto
    .createHmac('sha256', process.env.ZOOM_WEBHOOK_SECRET)
    .update(req.body.payload.plainToken)
    .digest('hex');
  return res.json({
    plainToken: req.body.payload.plainToken,
    encryptedToken: hash
  });
}
```

The signature check is a separate function:

```javascript
function verifyWebhook(req) {
  const signature = req.headers['x-zm-signature'];
  const timestamp = req.headers['x-zm-request-timestamp'];
  const payload = `v0:${timestamp}:${JSON.stringify(req.body)}`;
  const expected = `v0=${crypto
    .createHmac('sha256', process.env.ZOOM_WEBHOOK_SECRET)
    .update(payload)
    .digest('hex')}`;
  
  return signature === expected;
}
```

The two prefixes differ by one character. The signed string begins with `v0:`, using a colon, and the expected signature begins with `v0=`, using an equals sign.

Only an event that passes verification goes further. The handler appends it to the meeting's `events` array with its type, an ISO timestamp and the payload, then updates the meeting's state and responds with HTTP 200. A validation challenge returns early, so it is never added to a meeting's event log.